Joining the waitlist at https://claude.com/product/claude-duet is how a user gets access to signing in with saved 1Password logins in Claude Duet. Claude Duet is a research preview, and the feature is offered with it in early access. The Claude marketplace entry that provides the feature and points to that waitlist is the 1Password connector.